Suppose Claude changes directory with one bash call and runs a build with the next. For the second command to see the effect of the first, the same shell session has to stay alive in between, and the developer's application is what keeps it. Files edited through the text editor tool are likewise kept by the application's filesystem across turns. The reason is that the Claude API is stateless, and `bash_20250124` and `text_editor_20250728` are client-executed tools.